**Telling request types from response types in the Go SDK's Bedrock calls**

When Go code mixes types named `anthropic.BetaBedrock...` and `anthropic.BetaManagedAgentsBedrock...`, the prefix shows which way each one travels. The shorter prefix marks a params struct that the caller supplies, and the longer one marks most of the values that come back. Both families serve one beta part of anthropic-sdk-go, Anthropic's Go SDK, where agents, sessions and memory stores are reached as `Agents`, `Sessions` and `MemoryStores` under `client.Beta.Bedrock`.

```go
var params anthropic.BetaBedrockSessionNewParams
var session *anthropic.BetaManagedAgentsBedrockSession
session, err = client.Beta.Bedrock.Sessions.New(ctx, params)
```